The author of a grant-proposal editor chose the forgiving retry setting and deleted the 400 handler, expecting every retry to go through. Errors still reach users when a second model is asked to finish a half-written paragraph.

The setting is the `best_effort` mode of fallback credit, the Claude Platform beta that redeems a refusal's token on another model. It doesn't cover every continued response, which is a retry that sends the partial output back to be finished. If the token of a continued response fails, `strict` mode returns a 400 error, and `best_effort` does too on models that reject prefill. When the request can't be continued at all, a continued response gets a 400 error in both modes.

The 400 handler has to return. No branch is needed for the reason `continuation_excluded`: it's never returned, because that case is always the 400 error.